**Q: New to the Zoom Video SDK UI Toolkit here. What calls start and stop a session, and how do I find out when either happens?**

Two core methods handle starting and stopping, and four listener methods handle notifications, as listed in the Zoom plugin's `ui-toolkit/web` skill in the anthropics/knowledge-work-plugins repository:

```javascript
uitoolkit.joinSession(container, config);
uitoolkit.closeSession(container);

uitoolkit.onSessionJoined(callback);
uitoolkit.onSessionClosed(callback);
uitoolkit.offSessionJoined(callback);
uitoolkit.offSessionClosed(callback);
```

`joinSession` takes the container element and a config object, while `closeSession` takes only the container. In the skill's examples, the container is a page element and the config includes `videoSDKJWT`, `sessionName`, `userName` and `features`. Pass a callback to `onSessionJoined` or `onSessionClosed` to react to those events; each has a matching `off` method, `offSessionJoined` and `offSessionClosed`, which also takes a callback.